**Q: Where's the toggle for Unified Claude in the admin console? And which config key does it change?**

In the Enterprise Admin Console for Claude Desktop 3P, go to **Organization settings > Desktop 3P > Capabilities**. Use the **Unified Claude** switch under **Allowed surfaces**, and then click **Save changes**. The switch sets `desktopHome` to `standard` or `off`. Unified Claude is the experience that combines chats and longer tasks, and turning it off turns off the Claude tab without affecting Code. A group's permission policy has its own switch. Switches under **Allowed surfaces** have no **Turn off for everyone** button, so if a group's policy keeps Unified Claude on, change that policy to turn it off.